**Why the half-finished feature isn't there**

Three days into a checkout redesign, Amara has a feature branch with several commits that exist only on her laptop. She starts Claude Code with `--worktree` to try an alternative approach, and the new copy looks like the team's default branch with none of her work.

That is the default of Claude Code's `worktree.baseRef` setting, which chooses the ref new git worktrees branch from. It takes one of two strings:

- `"fresh"` (default): branch from `origin/<default-branch>`, giving a clean tree that matches the remote
- `"head"`: branch from the current local `HEAD`, so unpushed commits and feature-branch state are present

Amara wants the second:

```json
{
  "worktree": {
    "baseRef": "head"
  }
}
```

The key works in user, project, local, or managed settings. A colleague who wants each task to begin from the remote's state can leave it unset.